**Product wants a progress bar showing each customer how close they are to their cap, plus the reason whenever they're blocked. Feasible?**

Neither part is possible from your side. A Linked billing app (Claude Platform, beta) can't see the spend cap that a customer set for it or how much of that cap has been used.

The refusal doesn't fill the gap. `linked_organization_spend_limit_reached` can come from three causes, and the error doesn't say which:

- your app's spend cap
- the organization's **Monthly spend limit**, which covers all of its usage
- a lack of credit that can pay

When the error appears, have your product ask the customer to check all three: their cap for your app, their organization's **Monthly spend limit**, and their credit.